A furniture retailer rewrites its product descriptions overnight with a Go service that submits thousands of prompts to Claude as one asynchronous job. Ten minutes in, the developer spots a typo in the prompt template and wants to stop the job.

That job is a Message Batch, a set of Messages API requests processed asynchronously through Claude's Message Batches API. The Claude Go SDK cancels it with `client.Messages.Batches.Cancel`, which takes a context, the batch ID and a params struct:

```go
canceled, err := client.Messages.Batches.Cancel(ctx, batch.ID, anthropic.MessageBatchCancelParams{})
if err != nil {
    log.Fatal(err)
}
fmt.Println(canceled.ProcessingStatus)
```

The third argument is easy to forget. Even with nothing to put in it, `anthropic.MessageBatchCancelParams{}` is still passed after the batch ID. `Get` follows the same pattern with its empty `anthropic.MessageBatchGetParams{}`.